**Worked example: stopping voice sharing and removing what was shared**

Priya uses Claude for Android on a Pro plan. Two weeks ago she opted in to sharing her voice mode recordings with Anthropic, an option offered on Free, Pro, Max, and Ultra plans in Claude for iOS and Android. She has decided to stop, and she would like a copy of the recordings before they go.

**First, she stops new sharing.** In Settings > Privacy she turns off **Allow us to use your voice data**. New recordings are no longer shared, but the ones from the past two weeks remain, because this switch doesn't delete anything already shared.

**Second, she gets her copy.** Priya exports her Claude data. Any recordings she has shared are included in the download.

**Third, she deletes.** She taps "Delete shared recordings." This removes every recording she has shared, across every organization she uses Claude in.

Other routes lead to deletion as well:

| Action | What it removes |
|---|---|
| Tapping "Delete shared recordings" | All shared recordings, across every organization |
| Deleting the Claude account | All shared recordings |
| Deleting a chat | Any recording kept from that chat |
| Doing nothing | Each shared recording, after the 30-day retention period |

If Priya had wanted to remove the recording from only one conversation, deleting that chat would have done it. If she had skipped the third step, Anthropic would have kept the shared recordings for 30 days, then removed access and deleted them from its systems.